`status.reason` is the field to read after a Safety Case file in your Case bucket changes to `status.type` `closed`. In Enterprise Frontier Safeguards (beta), that file is Anthropic's request for your team to investigate a set of messages. The field can be `null`, and this can happen even if Anthropic has your response. A `null` reason is therefore no evidence that the response was missed; it simply lacks the confirmation given when `status.reason.type` is `responded`.